Claude Academy's course on building an MCP server, found at academy.claude.com/courses/build-an-mcp-server, shows how to build an MCP server for an API that already exists. An API built by your own team is one example. MCP stands for Model Context Protocol, and an MCP server is what connects Claude to an API you have access to.